A pediatric researcher has one calculation showing how many children her trial needs, but her department chair asks two things. What happens if the guesses behind it are a little off, and will the trial be large enough to compare younger and older children?

Both questions appear in Section 9.2 (Sample Size Determination) of the NIH Phase 2 and 3 protocol template that ships with the clinical-trial-protocol skill in Anthropic's anthropics/healthcare repository. The template asks investigators to present calculations from a suitable range of assumptions, in order to gauge the robustness of the proposed sample size. It then asks them to discuss whether the sample size provides sufficient power for secondary endpoints or exploratory analyses, such as subgroup analyses or moderator analyses involving an interaction term (see Section 9.4.9, Exploratory Analyses). She reruns her calculation under several assumptions and adds a paragraph on the age comparison.